**I debug with a terminal open. Is there a one-liner to watch Claude for Desktop's MCP logs live while I trigger tool calls?**

Yes, use `tail` on the log directory. The command lists recent log lines and then keeps following new ones as Claude for Desktop writes them.

On macOS:

```bash
tail -n 20 -f ~/Library/Logs/Claude/mcp*.log
```

On Linux:

```bash
tail -n 20 -f ~/.config/Claude/logs/mcp*.log
```

The `mcp*.log` pattern matches both kinds of Model Context Protocol (MCP) log: `mcp.log`, with general logging about connections and connection failures, and the `mcp-server-SERVERNAME.log` files, with each named server's stderr output. Leave it running, ask your question in the app, and check the output for errors.